An account executive complains that a lead she expected went to a colleague, and she says she never heard about it. The marketing operations analyst who administers lead routing has to find out what took place.

Finding out what happened to a record is one of the admin abilities of the LeanData MCP, the Claude marketplace plugin that connects Claude to LeanData Orchestration and Scheduling. An admin can have it explain how a record was routed, trace the record's history, and confirm that a notification or meeting happened.

The analyst can begin with a question modeled on the example in the plugin's listing: "Why did the jane.doe@acme.com lead go to Alex?" He can then ask Claude to trace that lead's history and to confirm whether a notification happened, which addresses the second half of the complaint.